The CA upload for an MCP tunnel in Claude Enterprise is not a complete test of your certificate authority (CA). It can succeed for a CA that misses a certificate requirement. An intermediate CA is one such case: it uploads without an error although the tunnel requires a private, self-signed root. Because success proves so little, also check any server certificate that you issue from the uploaded CA.